**Q: We run a few MCP servers on our internal network, and I'd love for Claude to use them. My assumption is that we'd have to open an inbound port or put the servers on the public internet first. Is that right?**

No, MCP tunnels avoid both steps. Anthropic announced the feature on May 19, 2026, as a research preview for API accounts. MCP tunnels connect Claude to MCP servers that live inside your private network without opening inbound ports and without exposing services to the public internet. Your servers can remain where they already are, on the private network, and Claude reaches them through the tunnel. Because the feature was released as a research preview, you need to request access.